**Decision guide: where to look while you build signing in with Claude**

Signing in with Claude (beta) adds Claude as a login option for your connector, app, or website through Claude Platform OAuth. Match your question to the right material with the cases below. Because this is a Beta Service, endpoints and parameters can change, so check values again before you rely on them.

*You don't have a client ID yet.* Start with setup, where you register your product as an OAuth app and get its client ID. One registration serves both your connector and your product. You need a Claude Console organization on the first-party Claude API (`api.anthropic.com`).

*You need to know which endpoint to call, how your client authenticates, or what an error means.* Open "OAuth endpoints and parameters." Endpoints, client authentication, and errors are the topics it covers:
https://platform.claude.com/docs/en/manage-claude/oauth-apps/endpoints-and-parameters

*You need the values for a sign-in request, or the values found in an ID token.* Open "Sign-in scopes, tokens, and claims." The ID token is the signed token that your app receives after the user approves, and this reference defines what it and the request use:
https://platform.claude.com/docs/en/manage-claude/oauth-apps/sign-in-with-claude-scopes-tokens-and-claims

*You want new ID tokens later,* for example to confirm that a user's access hasn't ended. Ask for offline access. Such a sign-in creates a sign-in connection, which either you or the user can end.

*You want customers to pay for the Claude usage in your product.* That need belongs to Linked billing, a separate feature. An approved sign-in doesn't let your app bill the user or use Claude on their behalf.